A solo developer making a language-tutoring app wants to subscribe to Claude from his AWS account. Midway through, the screen seems stuck and he is tempted to close the tab.

He should wait. Sign-up for Claude Platform on AWS goes like this:

1. In the AWS Console, open the **Claude Platform on AWS** service page and click **Sign up**.
2. Review Anthropic's End User License Agreement, the AWS Privacy Notice and the AWS Customer Agreement, then tick the agreement checkbox.
3. Click **Continue** and remain on the page.

A **Sign-up in progress** banner shows for a few minutes while AWS arranges the AWS Marketplace subscription, and the redirect then happens by itself. Had his organization received a private offer from Anthropic, the Console would find it and ask him to accept it in AWS Marketplace.